**Q:** My config has entries for `shell` and `search` and I'm not sure those are real. What identifiers does `agent_toolset_20260401` actually use?

**A:** Neither of those appears in the toolset. `agent_toolset_20260401`, the built-in toolset for Claude Managed Agents (beta), has eight tools with these names:

- `bash`
- `read`
- `write`
- `edit`
- `glob`
- `grep`
- `web_fetch`
- `web_search`

For a shell, use `bash`. For searching, pick `grep` to search text or `web_search` to search the web. The `name` of each entry in the toolset's `configs` array takes one of these eight values. If you run on Amazon Bedrock, note that `web_fetch` and `web_search` are not available on that platform.